The partnerships manager at a security software startup has news from engineering: the product can now pull in customers' Claude usage data through Anthropic's interface for security teams. He wants to know how the company can join the providers that Anthropic works with.

That interface is the Claude Compliance API, which gives enterprise security and compliance teams programmatic access to conversation content from Claude Enterprise and activity events across Claude Enterprise and the Claude Platform. In its announcement of May 21, 2026, Anthropic invited security partners to apply to join its network of integration partners. The invitation is addressed to security, compliance or IT platforms that have built a Compliance API integration, so the startup's finished integration meets that description. The manager's next step is to submit an application through the link in the announcement.